Nadia trains models overnight. She leaves an interactive Claude Code session open with a `/goal` condition set and a training job running as a background shell command. In the morning she counts three unprompted turns in which Claude looked at the job, then silence for the rest of the night.

Those turns were idle check-ins, which Claude Code starts on its own in an interactive session to ask Claude about background work that is keeping the goal waiting. They are capped: Claude Code starts at most three per goal between the user's prompts. The third one says that idle check-ins are paused until she sends another prompt, so scrolling back to it explains the quiet. Sending a prompt ends the pause.

The limit depends on the version. Before Claude Code v2.1.246, idle check-ins were uncapped, and idle check-ins of any kind require v2.1.236 or later.